Handing Claude the job of switching a codebase over to Claude Sonnet 5.6 takes one line, written as a `/claude-api` command:

```text
/claude-api migrate this project to claude-sonnet-5-6
```

A developer who wants only a list of what the move would break, with no files edited, uses a different request under the same command:

```text
/claude-api list what breaks moving to claude-sonnet-5-6. Don’t edit code.
```